`/financial-statements` and `/close-management` are two skills in the Finance plugin for Claude Cowork, and they do different jobs. The first generates financial statements, namely the income statement, balance sheet and cash flow statement, with period-over-period comparison and variance analysis. The second manages the month-end close process itself, handling task sequencing, dependencies between tasks and status tracking.